**In my data model, should I tie a Linked billing link to the individual who clicked approve, or to their company?**

Tie it to the company's Claude organization. When a customer links your OAuth app under Linked billing (a beta feature of Claude Platform OAuth), the result is a connection between their Claude organization and their user profile, the record in your organization that stands for that customer. The organization owns that connection. The approver doesn't. If the Admin who approved your app later leaves the company, the connection stays in place, so you shouldn't treat a staff departure as the end of the link.